**Can I delete my function that relocates `cache_control` after each reply?**

*My tutoring bot strips the old marker and stamps a new one on the newest message before every Claude call. It feels fragile.*

You can, if you switch to automatic caching. Set one `cache_control` field at the top level of the Messages API request:

```json
{ "cache_control": { "type": "ephemeral" } }
```

For each request, the system applies the cache breakpoint, the end of the cached prefix, to the last cacheable block. As turns accumulate, that point advances by itself: earlier content is read from cache and the new turns are written. No markers need moving or updating, which is why this mode suits a growing chat history. Keep your function only for Amazon Bedrock (`bedrock-runtime`), where the top-level field causes a 400 error.